An administrator in Claude Enterprise who creates an Enterprise Admin API key in one organization should expect it to act there and nowhere else, since that is the rule for most scopes. Access to other linked organizations under the same parent organization is possible only for certain scope types. The exceptions number three: scopes for the Compliance API, scopes for groups (`read:rbac_groups`, `write:rbac_groups`), and the scope for audits (`read:org_audit`).